CloudTrail **Event history** in `us-east-2` shows who reaches an Amazon S3 bucket used with Enterprise Frontier Safeguards, a Claude Platform beta. Use that region even when the bucket lives elsewhere. Look at each `AssumeRole` call into the IAM roles that your setup created: every one should come from the Anthropic AWS account that your setup file named. In the Claude Console's setup files, that account is `804820989669`. Contact your Anthropic account team if you find another caller.